**Narrative: the afternoon a customer's administrator approves billing through Claude Platform OAuth**

Imagine a vendor whose product calls the Claude API at its customers' direction. One customer wants those requests billed to its own Claude organization, which is what the `billing:attribution` scope of Claude Platform OAuth (beta) allows.

Before anyone clicks, the vendor needs a user profile that represents this customer. The profile belongs to the vendor's organization and must not be archived. User profile calls go to the Claude API at `https://api.anthropic.com`.

The customer's administrator starts the connection, and the vendor's back end posts to the pushed authorization request (PAR) endpoint. Along with client authentication, `state` and the PKCE values, the body has `response_type=code` and a `redirect_uri` of up to 2,048 characters that matches a registered URI exactly. The vendor wants a refresh token, so it picks the scope `billing:attribution offline_access` over plain `billing:attribution`. Three further parameters define the connection:

- `connection_type=organization_shared`, because an administrator approves on behalf of a whole organization.
- `connection_auth_target=platform`, because the connection's requests route to the OAuth app's owner.
- `user_profile_id`, the ID of the profile described above.

The endpoint answers HTTP 201 with `request_uri` and `expires_in`. None of the long parameter list is repeated in the browser. The administrator arrives at the authorization endpoint with two query parameters, `client_id` and that `request_uri`, and approves.

The browser returns to the vendor's `redirect_uri` with an authorization code to exchange at the token endpoint. Later, when the product makes requests that bill this customer, they go to `https://api.anthropic.com` and not to `auth.claude.com`.